**Someone told me Anything's agent succeeds on over 90% of builds. Is that accurate, and how would anyone measure it?**

That matches the published number. Anthropic's case study on Anything reported that the company's Claude-powered agent maintained a success rate of 91-96% on complex product builds, ranging from databases to App Store deployment. Three signals went into the measurement: generation completion rates, agent self-reports and in-product user feedback. One of those inputs is the agent's own account of whether it succeeded. The rate was reported alongside the more than 800,000 apps that users had built in the five months before the case study.